Before a demo, a solutions engineer named Elif wants her research agent running on her laptop as something that stays up and handles follow-up questions. She also wants a quick way to confirm it is alive before the audience joins.

Tier 1b, the hybrid mode of the Claude Cookbook recipe "Hosting your agent", fits: a long-lived Python FastAPI server wraps the Claude Agent SDK agent and resumes conversations. With `ANTHROPIC_API_KEY` set in `hosting/.env`, she runs:

```bash
cd hosting/docker && docker compose up --build -d
sleep 3
curl -s http://localhost:8000/health
```

The compose command builds the `research-agent` image, starts the container and mounts `./sessions` at `/data` so transcripts survive restarts. A healthy server answers `GET /health` on port 8000 with status 200 and `{"status": "ok"}`. It has no authentication, so wider access requires a gateway in front.